An unattended Claude Code background session, meaning one with no terminal attached, got a flat refusal for `/install-github-app` and for the `/mcp` settings list in versions v2.1.208 through v2.1.215. Release v2.1.216 replaced the refusal with a visible request for attention. The session's row in agent view (`claude agents`, research preview) named the command, and the way forward was to attach and re-run it. The group that held such a session was `Needs input`.